Priya runs finance operations at a logistics company, and each month she splits the bill for Claude's work in Slack evenly across five departments because she has no better number. The warehouse team complains that it barely uses Claude.

Claude Tag, which is Claude working in Slack, has a per-person breakdown of channel spend. The Usage and Cost Analytics API reports an organization's spend, and when its cost endpoint is grouped by `claude_tag_user_id`, it returns one row for each Slack user that Claude did work for. Priya can match those users to departments and use the rows for showback (reporting who used what) or chargeback (billing departments internally). The API requires a Claude Enterprise plan, and the cost endpoint is in beta. Some spend has no attributed user and lands in a row with a null ID.